A board-game publisher has two small Python programs in mind. The first is a plain script that turns rulebook drafts into one-paragraph summaries, running top to bottom. The second is a rules-question service written with `async` and `await`. The developer wonders whether the two need different libraries to reach the Claude API.

One package covers both. The Anthropic Python SDK is published as `anthropic`:

```bash
pip install anthropic
```

After a single `import anthropic`, two clients are available. The synchronous `anthropic.Anthropic()` suits the summary script, and the asynchronous `anthropic.AsyncAnthropic()` suits the rules-question service.

```python
import anthropic

client = anthropic.Anthropic()             # rulebook summary script
async_client = anthropic.AsyncAnthropic()  # async rules service
```

Each program creates only the client that matches the way it is written.